**We run Kubernetes and want CPU caps and separate network rules for each Claude Managed Agents session on our own infrastructure. Is there a pattern for that?**

Yes: sandbox per session. In this deployment pattern for self-hosted Managed Agents (beta, header `managed-agents-2026-04-01`), a poller claims sessions from the queue and launches a fresh sandbox for each one. A Helm chart for Kubernetes is available for it.

It is the choice for stronger isolation than in-process execution gives, where the claiming worker runs tool calls in one shared working directory. The reasons to pick it are a fresh filesystem, resource limits, or per-session network controls, and your request covers two of the three. The `ant` CLI and the Python, TypeScript and Go SDK workers all support it.